Dropping a key from the API response does not excuse a checkpoint from carrying that key's signature: if a required signer is missing from the served keys, a freshly fetched checkpoint is refused. In the other direction, a served key is discarded unless its algorithm is supported and the locally computed SHA-256 of its base64-decoded `public_key` matches a published value. For the beta Access Transparency transparency log on the Compliance API, the reference for accepted fingerprints, key dates and required signers is Anthropic's Published key fingerprints table rather than the verifier key set.